The buyer-list skill, from the Investment Banking plugin in Anthropic's anthropics/financial-services repository, advises researching recent M&A activity among potential acquirers. Its reasoning is that buyers who just did a deal in the space "are either hungry for more or tapped out". The skill also says to check direct competitors, the companies in the same space as the target, for antitrust concerns and to flag any that might face regulatory issues.